**How long does the Claude API keep a JSON schema I send for structured outputs? And is a strict tool's schema treated differently?**

The schema is cached for up to 24 hours since its last use, as an optimization. Strict tool use (`strict: true` on tools) is treated the same way, because it runs through the same grammar pipeline.

Prompts and responses follow a different rule. Structured outputs have qualified eligibility for zero data retention (ZDR), and restrictions apply to Covered Models. Your prompts and Claude's responses are not retained beyond the API response, except where a model's own data retention requirements apply, or where retention is needed to comply with law or combat misuse.